`amazon-ads-budget-pacing` is a skill included in Amazon Ads Optimizer – Automations.app, a plugin listed in the Claude marketplace. Its listing gives it two tasks. The first is diagnosing the pacing of Amazon Ads campaigns, that is, the rate at which they spend their budgets. The second is proposing changes to budget allocation, with the condition that those changes stay within the approved total.